**`@anthropic-ai/aws-sdk`, `aws.ClientConfig`, `AwsClientOptions`: the AWS key options**

The AWS key options of the Anthropic SDKs send their value as `Authorization: Bearer` in the releases for Claude API version `2026-10-21`, as does the `ANTHROPIC_AWS_API_KEY` environment variable. They are:

- TypeScript: `apiKey` in `@anthropic-ai/aws-sdk`
- Go: `APIKey` in `aws.ClientConfig`
- Python: `api_key` of `AnthropicAWS`
- PHP: `apiKey` of `Anthropic\Aws\Client`
- Ruby: `api_key:` of `Anthropic::AWSClient`
- C#: `ApiKey` in `AwsClientOptions`, in the `Anthropic.Aws` release that depends on v13 of `Anthropic`

Java's `AwsBackend` builder was already sending a bearer token.